**Q: I'm new to AgentCore. I gave the role in Anthropic's long-horizon coding agent demo the CloudWatch Logs permissions it lacked, and I still see no container logs. What else could be wrong?**

A: Check the log group name. LEARNINGS.md in anthropics/riv2025-long-horizon-coding-agent-demo, an archived repository built for the AWS re:Invent 2025 demo, records this failure. The Makefile told OTEL (the OpenTelemetry exporter) to send logs to:

```
/aws/bedrock-agentcore/runtimes/<RUNTIME_ID>
```

AWS Bedrock AgentCore actually creates the group with a suffix:

```
/aws/bedrock-agentcore/runtimes/<RUNTIME_ID>-DEFAULT
```

Here `<RUNTIME_ID>` stands for your AgentCore runtime ID. The ADOT sidecar, which forwards the telemetry, routes logs by the `x-aws-log-group` header. With the wrong name in that header, CloudWatch never received any container logs, even after the IAM permissions had been fixed.